**Q: I sign in to Claude Code with an API key. I thought moving a session over to Claude Desktop wasn't an option for me?**

That changed on December 14, 2026. Claude Code 2.1.347 added both the `/desktop` command and the `claude --desktop` command-line form for people signed in with an API key or a Console account.

```
/desktop
claude --desktop
```

The first line is typed inside a session, and the second is run from your shell. `/desktop` asks before it copies your session to Claude Desktop, so you get to confirm first. If you use an API key or a Console account and these don't work for you, run `claude --version` and update to 2.1.347 or later.